Argo CD and `kubectl apply` deployments of the Claude Enterprise MCP tunnel stack use the Helm instructions for configuration. The exception is any place where the instructions have a heading or tab that names the tool specifically, in which case that version applies. Whatever the deployment method, editing a setting on an install that is already running has a required follow-up: the operator must apply the change.